A front-end developer used two Claude Code features at his previous job and tries both on his first day at a new one. One produces an error that mentions a gateway, and the other isn't available at all.

His new employer connects Claude Code through the Claude apps gateway, a self-hosted service that sits between Claude Code clients and the model provider. Remote Control is not available on gateway sessions, and the CLI shows an error naming the gateway when it is attempted. `/design-sync` is also not available, because it needs claude.ai, which the Claude Code CLI doesn't contact on gateway sessions.

Both are listed limitations of gateway sessions. Claude Code uses one sign-in at a time, and a gateway sign-in takes the place of a Claude for Teams or Enterprise login.